Students on a tutoring site sometimes paste entire textbooks into the chat box. The site's developer guesses at size by counting characters, and some huge, barely useful requests still go through to Claude and get billed.

The Claude API's token counting endpoint replaces the guess. It returns the exact input token count for a request without running inference, so an oversize payload can be gated, truncated or rejected before anyone pays to process it. In the Anthropic Python SDK, with `MODEL` as the model ID and `LIMIT` as the site's own ceiling:

```python
count = client.messages.count_tokens(
    model=MODEL,
    messages=[{"role": "user", "content": pasted_text}],
)
if count.input_tokens > LIMIT:
    raise ValueError("Please paste a shorter excerpt.")
```

One exception applies: `count_tokens` rejects server tools such as tool search. For those requests, read the billed input from the `usage` of a `max_tokens=1` request.